# Briefing for Attorneys Reviewing `pia-generation` Output

This briefing covers what to look for in a Privacy Impact Assessment (PIA) drafted with the `pia-generation` skill of the privacy-legal plugin in anthropics/claude-for-legal.

**The basis for doing a PIA.** The skill instructs Claude to consult the team's house trigger and, in addition, to research the mandatory-assessment triggers of every applicable regime. Primary sources are to be cited and confirmed as current.

**The jurisdiction assumed.** The analysis rests on the jurisdictional scope in the team's configuration. The skill cautions that privacy rules, assessment triggers and lawful bases differ materially between GDPR, state consumer privacy laws and sectoral regimes. An activity, controller or group of data subjects under some other jurisdiction may make the analysis inapplicable as written.

**A statement when no history exists.** An empty search of the outputs folder should be reported explicitly, in wording such as "No prior triage or PIA on this activity in outputs folder; this is a cold start". That line tells the reviewer that the check ran and left nothing to reconcile.

**A reconciliation when an earlier PIA exists.** The new PIA must say why it supersedes the old one: a scope change, a new data category, a vendor change or a regulatory change. It must also list the conclusions carried over and those revised, with the reason. The skill treats an unexplained change of conclusion on the same activity as a contradiction invisible to the reviewing attorney.

**The severity floor.** Upstream severity is a floor under the plugin's cross-skill rule. Moving from a high-risk rating in a `use-case-triage` result to a low-risk PIA conclusion requires a statement of why and what changed.